What has to happen, who owns it and by when is recorded in the Action field of each category in a launch review. Four fields precede it: Checked (what was looked at), Finding, Detail (specific to the product requirements document, not generic) and Calibration (usually an FYI, usually needs work or usually blocks, per the config CLAUDE.md). Finding takes one of four values:

```markdown
**Finding:** [Clear | Needs work | Blocker | Skipped]
```

An inapplicable category gets a one-line reason without padding. This format is set by the launch-review skill of the product-legal plugin in Anthropic's claude-for-legal repository.